**Troubleshooting: preclinical study analysis with Claude and Benchling**

*Claude has no study data to compare.*
Check the connection first. Analyzing preclinical studies in Claude requires a link to your research data management system, the platform where the lab's experimental records are kept, whether that is Benchling or another one. If no such system is connected yet, set that up before asking for a comparison.

*It is unclear where Benchling gets connected.*
The place is Customize → Connectors. Connect the Benchling connector there and sign in with your Benchling account. That connector is what lets Claude pull data straight from your Benchling workspace.

*You are unsure what Claude can reach after connecting.*
With the Benchling connector in place, Claude has access to study data, experimental protocols and electronic lab notebooks. A question such as how two study designs differ draws on this material.

*The summary needs to point back to the underlying records.*
Ask for links explicitly, with wording like "link all my notebook entries." Claude responds by querying Benchling's database and returning the actual entry IDs, each with a clickable link. Those links preserve full traceability from the summary to the raw experimental data, which is essential for regulatory compliance and for internal validation. The instruction can be added to the end of a comparison request:

```
Summarize the study designs for ST042 and ST043 and how they're different, including a table indicating key differences. Link all my notebook entries and sources.
```

In the ST042 and ST043 comparison, the entries listed included EXP25000831, the primary study report for ST042, and EXP24000469, the HPLC analytical protocol for ST043.